On Friday, Amara's support tool paused Claude Code at a call to her ticketing system, waiting for a manager's sign-off. On Monday she resumes the session with `claude -p --resume <session-id>`, and her approval script never runs. The log shows no sign of it at all.

The place to look is the result's `stop_reason`. Her script is a `PreToolUse` hook that returned `"defer"` to pause the call. A result with `stop_reason: "tool_deferred_unavailable"` means the deferred call's tool isn't available in the resumed session, for example because its MCP server isn't connected. In that case the `PreToolUse` hook doesn't fire, which explains the empty log. The result's `deferred_tool_use` field names the tool, so Amara can see which one is missing, reconnect the ticketing MCP server, and resume again to run the call.